Dmitri is tidying a podcast studio's meeting tool. The object that mutes audio is passed through function after function, and he wonders whether he can simply fetch it again where he needs it.

He can. According to the Windows Meeting SDK guide in the Zoom plugin (anthropics/knowledge-work-plugins), each feature controller in the Zoom Windows Meeting SDK is a singleton, meaning only one instance exists, and it is reached through `meetingService`:

```cpp
// Always returns the SAME instance
IMeetingAudioController* ctrl1 = meetingService->GetMeetingAudioController();
IMeetingAudioController* ctrl2 = meetingService->GetMeetingAudioController();
// ctrl1 == ctrl2 (same pointer)
```

Two calls to `GetMeetingAudioController()` return the same pointer. The guide draws the practical consequence: "You can get the controller anywhere in your code without passing pointers around." Dmitri can remove the extra parameter and call the getter inside each function that works with audio.